**Two apps in the Console, and a connector to set up**

A team has one Claude Console app that signs people in to its product with Claude and another for Linked billing. To let new users sign up with Claude while adding its connector (a beta capability), the team opens the product's sign-in app and prepares that one. Had the product never supported signing in with Claude, the right move would be creating an app of the confidential client type.